A seventh-grade math teacher requests a lesson on ratios and never says which textbook or program her school follows. A plan that mentioned a program she doesn't use could leave her wondering why it was there.

Anthropic's `k12-lesson-plan-creation` skill has a rule for this case. The subject reference file that Claude loads may identify a source curriculum, for example IM (Illustrative Mathematics) for math or OpenSciEd for science. If it does, and the teacher is not curriculum-confirmed for it, Claude must never name that curriculum.

The ban covers the whole output and every chat message. The skill spells out the places: headers, footnotes, rationale sections, facilitation notes and the message that presents the finished artifacts. Data from the Learning Commons Knowledge Graph, the standards connector, still shapes her lesson; in the skill's words, it "informs the design without being cited."